Suppose a dashboard shows sessions from Claude Managed Agents (beta) ten at a time. It has to cap how many items come back and tell the API where to resume. The cap goes in the `limit` query parameter. The resume point goes in the `page` query parameter, which, despite its name, does not take a page number; it accepts an opaque cursor that a previous response handed out as `next_page` or `prev_page`. Most, though not all, Managed Agents list endpoints work this way, under what is called the `page` / `next_page` scheme.

```
GET /v1/sessions?limit=10&page=<cursor>
```